**Don't clean up the previous release too early**

After preparing self-hosted Claude Managed Agents 0.20.0, an operator may want to delete the earlier archive, images and settings. Those three things should stay so that a rollback remains possible. Even with them, going back can cost data: you might have to restore a backup and lose every write made after it. The cause is the upgrade's migration, an irreversible change to the database schema.